When a smart-home agent gets nothing back from its attempt to condense a long session, it resends the identical request three times and then gives up.

Three of the empty outcomes of on-demand compaction (beta, Claude API header `compact-2026-09-04`) call for a changed request. The response is a 200 with empty `content`, and `stop_reason` points to the change:

- `"max_tokens"`: the summary was cut off. Resend with a larger `max_tokens`, which caps the whole call, including any thinking.
- `"model_context_window_exceeded"`: the summarization prompt had no room. Resend with shorter `instructions` or fewer messages.
- `"tool_use"`: the model called a tool, perhaps one of the agent's light or thermostat tools, instead of writing the summary. Resend with `instructions` that tell it not to call tools.

The agent may also carry on without a summary and compact at a later turn.